**`claude-agent-sdk-demos` and the Claude Cookbook**

`claude-agent-sdk-demos` is the GitHub repository, at github.com/anthropics/claude-agent-sdk-demos, that holds complete, runnable example applications built with the Claude Agent SDK. The Claude Cookbook is a separate resource with a different kind of material: guided recipes for the Agent SDK, written in Python. Between them, the two locations cover both styles of example, with the repository supplying finished projects to run and the Cookbook supplying recipes to follow.